Release day at an indie puzzle-game studio ends with a Bash script that builds, tags and uploads. The build engineer wants it to ask Claude for patch notes too, but his first attempt is a tangle of hand-quoted JSON and text filters that pick apart the reply.

The `ant` command-line tool is Anthropic's official CLI for the Claude API, built for shell scripting and interactive use. It has typed flags and response transforms, which address the two fragile parts of his script: composing the request and reshaping the answer. He gets `ant` from the releases of `github.com/anthropics/anthropic-cli`, tries requests interactively in a terminal, then moves the working command into the release script. Using `ant` still means calling the Claude API directly, so his script sends each request and handles each response.